A config file in a patent-drawing search tool names two models, `claude-opus-4-6` for one job and `claude-sonnet-4-6` for another. The developer is moving both jobs to a hosted agent and wonders whether those names must change.

In Claude Managed Agents (beta), the model is part of the agent, the definition that also holds the system prompt, tools, MCP servers and skills. Both IDs are supported, so they can stay.

Supported Opus models:
* `claude-opus-5-6`, `claude-opus-5-5`, `claude-opus-5`
* `claude-opus-4-8`, `claude-opus-4-7`, `claude-opus-4-6`
* `claude-opus-4-5-20251101`

Supported Sonnet models:
* `claude-sonnet-5-6`, `claude-sonnet-5-5`, `claude-sonnet-5`
* `claude-sonnet-4-6`

The developer creates one agent per job, each with its model ID, and references the agents by ID when starting sessions. Managed Agents supports Fable, Mythos and Haiku models as well.